**Network request outside of sandbox** is a prompt in Claude Code's Bash sandboxing. In the Manual permission mode, it can appear when a sandboxed command tries to connect to a host, meaning a website or server, that you haven't allowed. Answering **Yes** allows that host for the session. Because a command can send anything it reads to an allowed host, avoid approving broad hosts such as `github.com`.